Keys with `read:compliance_user_data`, like keys with `read:org_audit`, can read flagged messages in some organizations on Claude Platform. Flagged messages are the messages that a Safety Case points to, and the beta Safety Cases API keeps their prompts and responses out of the case itself. The reach of these keys varies: some of them extend to the flagged messages of every organization under their parent organization.